**Progress-update `thinking` blocks on Claude Sonnet 5.5**

A progress-update `thinking` block is the content block in which Claude Sonnet 5.5 returns the longer notes it writes between tool calls. These notes are addressed to the user and cover two things: what the model has just found and what it is doing next. Length decides the block type. A note that runs longer than a sentence or two arrives as a progress-update `thinking` block, and a shorter remark stays an ordinary `text` block.